**A copied role with token permissions inside**

Henrik, a backend developer at a ferry operator, reuses a custom role from a build pipeline when he gives Claude in Slack access to Google Cloud. The role lets its holder issue tokens and sign them, which the pipeline needed.

His Claude Tag Google Cloud identity connection has no service account, so roles go straight to the federated identity, the identity that his workload identity pool admits. In this form, that identity must not hold any permission that mints credentials, such as:

* `iam.serviceAccounts.getAccessToken`
* `iam.serviceAccounts.signJwt`
* service account key creation

With one of them, Claude could obtain a Google credential that works outside Claude. Henrik removes them and keeps only what Claude needs. The other form of the connection, where Claude acts as a service account, grants one such permission on purpose, on one service account.